**Q: I've always changed SSO settings on each Claude organization's own "Identity and access" page. Our parent organization is now enrolled in Centralized Management. Same place?**

No, the location is different once the parent organization is enrolled in Centralized Management. In that setup, the parent organization's Owners and Admins manage three things at admin.claude.com: identity providers (IdPs), single sign-on (SSO) certificates, and verified domains. They do this there instead of in the settings of an individual Claude or Claude Console organization.

So if you plan to switch to another identity provider, it is a parent Owner or Admin who handles it, working at admin.claude.com. The per-organization migration steps on the "Identity and access" page are for organizations outside that arrangement.